An insurance adjuster's claims agent works through long chains of tool calls, and its 0.x code told the `anthropic` Python SDK to condense the history at 100,000 tokens. The team wants the same cut-off after upgrading to 1.x.

The `compaction_control` argument of the beta tool runner no longer exists in 1.x; server-side compaction, a beta, does the job. The old `context_token_threshold` carries over as the trigger's `value`:

```python
# 0.x
runner = client.beta.messages.tool_runner(..., compaction_control={"enabled": True, "context_token_threshold": 100_000})

# 1.x
runner = client.beta.messages.tool_runner(
    ...,
    betas=["compact-2026-01-12"],
    context_management={"edits": [{"type": "compact_20260112", "trigger": {"type": "input_tokens", "value": 100_000}}]},
)
```

The number 100,000 transfers unchanged. A threshold under 50,000 would not: that is the API minimum, so a smaller value has to be raised to 50,000.